Slack, Canva, Figma, Notion and Klaviyo are five of the MCP servers (integrations with outside tools) that Anthropic's Marketing plugin works with. Slack is for sharing drafts, reports and briefs with a team. Canva is for creating and editing design assets, and Figma for accessing design files and brand assets. Notion gives access to briefs, style guides and campaign documents. Klaviyo is for drafting and reviewing email marketing sequences and campaigns.